**Anthropic Ruby SDK 1.70.0: Managed Agents, web_fetch and user profiles**

Version 1.70.0 of the Anthropic Ruby SDK was released on 2026-09-10 with four API additions. Managed Agents gained auto mode tool permissions. Managed Agents sessions could mount public GitHub repositories without an `authorization_token`. The web_fetch tool received a new error code, `content_too_large`. Finally, the release added the `user-profiles-2026-09-04` beta value and `external_user_details` on user profiles.